Back from four days at a conference, a product manager finds hundreds of unread messages in her project's channel and needs to know what the team settled while she was away. This is the kind of use that Anthropic's Claude Cowork maturity model, in the guide "Deploying Claude across your organization," calls Level 0: using Cowork as a chat Q&A. The steps are to connect Slack or Drive, ask a question and get an answer. The guide's example prompt fits her case closely:

```
Summarize what was decided in #project-atlas this week.
```

She connects Slack, puts in her own channel's name and reads the summary. Level 0 is the lowest of the model's five levels. The level above it, Level 1, is where Claude starts creating new things such as decks, emails and spreadsheets.